`next_page` is the pagination token in a List Plugin Marketplaces response from the Claude API. Sending its value as the `page` query parameter in the following request retrieves the next page of data:

```bash
curl "https://api.anthropic.com/v1/organizations/plugin_marketplaces?page=page_MjAyNi0wOS0xNlQxNDowNTowOVo" \
    -H 'anthropic-version: 2026-10-21' \
    -H "Authorization: Bearer $ANTHROPIC_API_KEY"
```

The field is a string or null. This endpoint is part of the Plugins API, which Claude Enterprise organizations alone can use; it is not available to Claude Platform (Claude Console) organizations or organizations with HIPAA readiness enabled.